**Running the Claude Code Base Action without a static credential**

Workload identity federation lets the Claude Code Base Action fetch the workflow's GitHub OIDC token, which the Claude Code CLI exchanges for a short-lived access token. The job needs `id-token: write`. The service account the token acts as (`svac_...`) goes in `anthropic_service_account_id`, the workspace (`wrkspc_...`) in `anthropic_workspace_id`, the organization UUID in `anthropic_organization_id`, the audience of the OIDC token request in `anthropic_oidc_audience`, and the federation rule (`fdrl_...`) in `anthropic_federation_rule_id`. Setting `anthropic_api_key` or `claude_code_oauth_token` alongside them should be avoided, because a static credential takes precedence and federation will not be used.

```yaml
permissions:
  contents: read
  id-token: write
```